**Is a Claude fallback retry lost if its credit token is bad?**

No: the retry on the fallback model is not failed by a failing token. A refusal (`stop_reason: "refusal"`) may come with a credit token, which the SDK passes along when it resends the request to an entry from the fallback list. The beta client-side refusal fallback middleware in the Claude SDKs gets this tolerance by sending the token with `mode: "best_effort"`.